**Q: Halfway through setting up corporate-legal it asked for our board minutes, and I don't have them handy. What are my options, and will it just barrel ahead without me?**

The cold-start-interview skill in Anthropic's corporate-legal plugin tells Claude to wait. Some questions need you to type, describe or upload something, such as a prior issues memo, board minutes, consent precedent or an org chart. For these Claude is to say so explicitly ("This one needs a typed answer — I'll wait.") and hold the next question until you respond. For an upload you have three choices: paste the contents, share a file path, or say "skip for now." If you skip, the gap is flagged in your practice profile so you can fill it later.